**Who speaks for Claude in commerce: the testimonials in Anthropic's commerce agents article**

Anthropic's article "Building commerce agents with Claude" launched a blueprint for commerce agents, a set of harnesses, patterns and guardrails with reference implementations of a shopping agent and a merchant agent. Under the heading "Trusted across the industry", it gathers statements from companies that serve shoppers, travelers, subscribers and merchants and that build and run agents on Claude. Priceline (with its assistant Penny), Intuit, Klaviyo, Wix, Zomato and Square appear among them, alongside partner statements from Visa and Accenture. Each statement is the company's own claim.

Travel supplies the argument about complexity. The statement on Penny calls a trip "one of the most complex things a person buys", since it involves flights, hotels, cars and dozens of options to weigh. Penny works through these in one conversation and surfaces the best options and best value, and the company says it built Penny's latest generation on Claude "because that kind of reasoning is exactly what Claude models are good at."

Trust recurs in several other statements. Visa reports that merchants want more control over how AI engages their customers, and describes its collaboration on the blueprint as joining Claude's intelligence with the trust, security and global reach of the Visa network. Square, which is building agentic tools that watch sales, labor and inventory while keeping sellers in control, says trust "is the hardest part of that work" and that Claude helps it meet a high standard.

Accenture adds consumer data from its latest research: 85% are now open to collaboration with an AI agent, and nearly three in four would trust a personal AI agent more than their best friend to make a purchase on their behalf.